**Q: What sections and word counts does the initiating-coverage company research document use?**

Step 7 (Synthesis and Writing) of Task 1 (Company Research), in the initiating-coverage skill of Anthropic's financial-services repository, sets out nine sections with word targets:

1. Company Overview: 800-1,200
2. Company History: 800-1,200
3. Management Team: 1,000-1,400
4. Products & Services: 700-1,000
5. Customers & Go-to-Market: 500-700
6. Industry Overview: 800-1,200
7. Competitive Landscape: 700-1,000
8. Market Opportunity: 500-700
9. Risk Assessment: 600-900

Management Team has the largest target. Customers & Go-to-Market and Market Opportunity share the smallest.